# Two clocks in self-hosted Claude Managed Agents: 3 minutes and 10 minutes

Code that reads a session's event stream on a self-hosted Claude Managed Agents server meets two time limits. They measure different things and need different responses.

**About 3 minutes: the worker clock.** Built-in tools such as `bash` run on a worker that serves the session's environment. Such a call normally doesn't pause anything. When no worker takes it for about 3 minutes, the session pauses with the stop reason `requires_action`. Your code owes no answer here. Leave the stream open, and the turn continues once a worker runs the call.

The same stop reason also appears for a custom tool call or a request to confirm a tool call. Waiting won't end that kind of pause, because only your code can answer it.

**10 minutes: the stream clock.** After 10 minutes without events, the server can close the stream, even when the agent is busy. A simple Python `for event in stream` loop doesn't reconnect, so a closed stream is no proof that the turn finished.

**What does signal the end.** A read loop should stop on `session.status_terminated`, and on `session.status_idle` whose `stop_reason.type` is anything other than `requires_action`. It should read past `session.error`, since the server can retry the failed model call.

**Checking from outside the loop.** The server's browser console shows a session's status, and so does this command:

```bash
ant beta:sessions connect sesn_011CZkZAtmR3yMPDzynEDxu7
```

Look for idle before you send another message with a loop that exits at the end of a turn. If the earlier turn is still in progress, its ending can stop your loop ahead of the new reply.